**Q: I'm new to MCP and looking at a server that uses Sampling. What does one message in a sampling request need to contain?**

Two fields are mandatory. In Model Context Protocol (MCP) Sampling, where a server asks the client to get a completion from a language model, every message MUST have a `role` and a `content` field. The role is either `"user"` or `"assistant"`. The content is a single content block or an array of blocks.

```json
{
  "role": "user",
  "content": { "type": "text", "text": "The message content" }
}
```

Before you build on this, know that Sampling is deprecated as of protocol version `2026-07-28`. New implementations SHOULD NOT adopt it, and existing ones SHOULD migrate to integrating directly with LLM provider APIs.